Thousands of secondhand listings arrive daily at a furniture marketplace, and Claude Opus 5 assigns each one a category and a condition label. Sellers wait longer than they like before a listing goes live, and the token bill climbs every month.

The effort parameter, which controls how much the model thinks, addresses both complaints. On Claude Opus 5, the `low` and `medium` levels produce strong quality at a fraction of the tokens and latency of higher settings. They are meant to be used liberally, as the primary control for token cost and response time.

One condition applies: the lower level is right wherever quality holds. The developer should run the marketplace's own evals, a set of test listings with known answers, at the default `high` and again at `medium` and `low`, and keep the lowest level whose labels remain good enough.